Moving from Claude Opus 4.6 to Claude Opus 5.6 can turn standard-speed traffic into requests billed at premium prices, with no change beyond the model ID. This happens on platforms where Claude Opus 5.6 has fast mode, when old code still asks for it. Nothing forced its removal earlier, since Claude Opus 4.6 can take the request and run it at standard speed. Search the codebase for `speed: "fast"` before migrating.